"One credential for the whole panel" was the plan at a trivia-night app, whose developer is extending an operations panel to show cases raised about the organization's Claude usage and to open the messages that were flagged. He intends to reuse the Console Admin API key (`sk-ant-admin01-...`) that he created long ago.

Two exceptions in Compliance API key coverage affect that plan. First, a Console Admin API key works for Safety Cases only if it was created while the Safety Cases API was available. If his key predates that availability, an organization admin creates a new one on the Admin keys page of the Claude Console while the Safety Cases API is available.

Second, reading a flagged message takes an access token instead of a key. Neither a Console Admin API key nor a Compliance Access Key replaces the token for that step.